**Q: Do I have to write the `tools` definition for computer use by hand, or do Anthropic's SDKs help with that?**

The Anthropic Python and TypeScript SDKs help. Both have a class called the computer toolset, which is in beta. You subclass it and write one method for each action that your task needs, such as taking a screenshot, clicking or typing. The class then builds the toolset's `tools` entry for the Messages API request, so you don't write that entry yourself. In Python, check your installed version first: the computer toolset needs version 1.12.0 or later of the SDK.